**Why isn't Claude Managed Agents included in zero data retention, and is there any way around that?**

The reason is state. Legacy zero data retention (Legacy ZDR) means Anthropic does not store prompts or responses at rest after the API response is returned, apart from what's needed to comply with law or combat misuse. Claude Managed Agents is a stateful resource: its session transcripts persist until you delete them. Because of that persistence, Legacy ZDR doesn't cover it.

One exception exists. With self-hosted Claude Managed Agents, you store the transcripts yourself. If you aren't self-hosting, expect each session transcript to remain until you remove it, even when your organization holds a Legacy ZDR arrangement.